**Q: How can I mark a folder as trusted in Claude Code when no dialog ever shows up?**

Edit `~/.claude.json` and set `projects["<path>"].hasTrustDialogAccepted` to `true`. For `<path>`, use the repository root if the project is in a git repository, or the folder itself if it isn't.

```json
{
  "projects": {
    "<path>": {
      "hasTrustDialogAccepted": true
    }
  }
}
```

This helps in `claude -p` and SDK sessions, which never show the trust dialog, and with items such as subagent frontmatter hooks, for which no dialog is offered when only a parent folder is trusted. A trusted folder's files can run commands on your computer, so for a repository you didn't write, first read each `.claude/` folder and `.mcp.json` file in it, including those in subdirectories.